**The key and scope for checking member tagging**

An Enterprise Admin API key with the `read:project_tags` scope is what it takes to learn which tags members may put on chats and sessions. Use it to call List Project Tag Keys on Claude Platform, then read one field for the tag in question. Members can add the tag when that field is `true`. Its name is `allow_on_chats_and_sessions`, or `allowOnChatsAndSessions` in the Java and PHP SDKs and `AllowOnChatsAndSessions` in C# and Go. The check is useful alongside `claude_apps` reports in the Usage and Cost Analytics API, which are in beta with the header `analytics-usage-cost-2026-08-24`.